`Betas: []anthropic.AnthropicBeta{"output-300k-2026-03-24"}` is the Claude Go SDK setting that raises the `max_tokens` cap of a Message Batch (asynchronously processed Messages API requests) to 300,000. The line belongs inside `BetaMessageBatchNewParams`, the creation struct for `client.Beta.Messages.Batches`.

```go
anthropic.BetaMessageBatchNewParams{
    Betas:    []anthropic.AnthropicBeta{"output-300k-2026-03-24"},
    Requests: requests, // []anthropic.BetaMessageBatchNewParamsRequest
}
```

This beta works on supported models only. It does not apply to Claude Opus 5.6 or Claude Sonnet 5.6.